The programmatic-access install of Anthropic's MCP tunnel Helm chart (Claude Platform, research preview) follows a set sequence. It opens with Workload Identity Federation: register the cluster's OIDC issuer and create a federation rule. Next, export the chart defaults to `values.yaml`, then edit that file to set tunnel attachment and routes. Before installing, render the chart and review the manifests according to your organization's vetting practices. The export step looks like this:

```bash
helm show values \
  oci://us-docker.pkg.dev/anthropic-public-registry/charts/mcp-tunnel \
  --version 2.1.0 > values.yaml
```